After hand-editing her Claude Code settings file, a backend developer named Amara suspects a mistake. She also doubts that last week's update went through. Running `claude --version` prints a number but answers neither question, so she has been rereading the JSON by eye.

Claude Code has a fuller check, which she runs in her shell:

```bash
claude doctor
```

`claude doctor` prints diagnostics about the installation and the settings without starting a session. Its report covers install health, validation errors in settings files, and warnings with suggested fixes. It also shows the result of the last update attempt that Claude Code recorded, which addresses her second doubt. The diagnostics are read-only, so Amara applies any suggested fix herself.